During a day-long hackathon, an organizer's agent starts a fresh helper to summarize each project as it is submitted. After 25 projects there is no room for another helper, even though all the earlier ones finished hours ago and are doing nothing.

The cap comes from Claude Managed Agents multiagent sessions (beta): a session has at most 25 child threads, where a thread is the isolated conversation that a subagent runs in. Idle threads count toward the 25. A long session that needs more has to archive its finished threads.

Threads are persistent: the coordinator can send a follow-up to a subagent it called earlier, and that subagent retains its prior turns. The ones to archive are those with no further follow-ups coming. When many submissions are available together, repeating the same step across them suits a dynamic workflow run, which is on by default for the `multiagent_20261001` type.